**Coming from C#, where I wrote `new AnthropicClient()` to talk to Claude. Is Java the same idea?**

The Anthropic Java SDK uses a static method on a differently named class: you call `AnthropicOkHttpClient.fromEnv()`. That class lives in `com.anthropic.client.okhttp`, while the types for a Messages API request and its response (`Message`, `MessageCreateParams` and `Model`) live in `com.anthropic.models.messages`.

```java
import com.anthropic.client.okhttp.AnthropicOkHttpClient;
import com.anthropic.models.messages.Message;
import com.anthropic.models.messages.MessageCreateParams;
import com.anthropic.models.messages.Model;

static void main() {
    var client = AnthropicOkHttpClient.fromEnv();
}
```

No key is passed to the call. The SDK reads `ANTHROPIC_API_KEY` automatically, and if that variable isn't set, it uses the credentials from signing in with `ant auth login`. The Java quickstart needs JDK 25 or later.